**Timeline: one agent's life in Claude Managed Agents, told in IAM actions**

On Claude Platform on AWS, every stage in the life of a Claude Managed Agents agent is gated by an IAM action in the `aws-external-anthropic` namespace.

**Monday.** A developer defines the agent with `POST /v1/agents`, which needs `CreateAgent`. That permission does not start anything: opening a session with `POST /v1/sessions` needs `CreateSession`.

**Tuesday.** The definition is edited through `POST /v1/agents/{id}` (`UpdateAgent`) and a session through `POST /v1/sessions/{id}` (`UpdateSession`).

**Wednesday.** A teammate inspects the work. `GetAgent` authorizes `GET /v1/agents/{id}` and also `GET /v1/agents/{id}/versions`, while `GetSession` authorizes `GET /v1/sessions/{id}`. Other single-ID reads are named the same way: `GetModel` (`/v1/models/{id}`), `GetUserProfile` (`/v1/user_profiles/{id}`), `GetWorkspace` (`/v1/organizations/workspaces/{id}`) and `GetKey` (`/v1/organizations/external_keys/{id}`). CloudTrail logs the last two as Management events and the rest as Data events.

**Thursday.** The experiment ends. Archiving is a `POST` to a sub-path with an action of its own: `ArchiveSession` for `/v1/sessions/{id}/archive` and `ArchiveAgent` for `/v1/agents/{id}/archive`. `CancelBatchInference` (`/v1/messages/batches/{id}/cancel`) and `ArchiveWorkspace` (`/v1/organizations/workspaces/{id}/archive`) have the same shape. Of these four, only `ArchiveWorkspace` is a Management event.

**Friday.** The developer removes a session with `DELETE /v1/sessions/{id}`, authorized by `DeleteSession`. Its relatives are `DeleteFile` (`/v1/files/{id}`), `DeleteSkill` (`/v1/skills/{id}`), `DeleteBatchInference` (`/v1/messages/batches/{id}`), `DeleteUserProfile` (`/v1/user_profiles/{id}`) and `DeleteAccountTelemetryDestination` (`/v1/organizations/telemetry_destinations/{id}`).